**Getting alerted to a waiting permission request (Claude Agent SDK)**

After roughly six seconds of a permission request sitting on your `canUseTool` callback, a Claude Agent SDK session can alert your code. The alert comes through a `Notification` hook, the callback that receives the agent's system notifications and can pass them to a service like Slack. Check your version first: Python needs Agent SDK v0.2.139 or newer, and TypeScript needs Agent SDK v0.3.233 or newer. The notification type for this case is `permission_prompt`.